`customer-bucket-setup-gcs.tf`, the Terraform file for Google Cloud customer-owned storage in Enterprise Frontier Safeguards (beta), is applied from the folder you downloaded it to. Sign in twice with `gcloud`, enable three services on the project, then initialize and apply with five variables. Substitute your own values for these examples.

```bash
gcloud auth login
gcloud auth application-default login
gcloud services enable storage.googleapis.com --project acme-claude-storage
gcloud services enable cloudkms.googleapis.com --project acme-claude-storage
gcloud services enable iam.googleapis.com --project acme-claude-storage

terraform init
terraform apply \
  -var "project_id=acme-claude-storage" \
  -var "project_number=123456789012" \
  -var "organization_id=8a3f2c1e-5b7d-4e9a-a1c6-2f4e8d0b7c35" \
  -var "bucket_name=acme-claude-retention" \
  -var "region=us-east5"
```